**Which fields does a subagent have to fill in when it finishes, in Anthropic's orchestration mode example?**

Subagents in this Claude API example finish through a custom tool, `report_findings`. Its description says to call it exactly once, after investigating, and the call ends the subtask. Two top-level inputs are required: `summary`, two or three sentences of synthesis, and `findings`, an array of objects. Every finding requires three fields:

- `claim`: the finding in one sentence
- `evidence`: how it was verified (file, line or command output)
- `severity`: `high`, `medium`, `low` or `info`

An input matching the schema looks like this:

```json
{
  "summary": "The script computes Fibonacci numbers recursively. It runs correctly.",
  "findings": [
    {
      "claim": "fib(10) prints 55.",
      "evidence": "Output of running sample.py",
      "severity": "info"
    }
  ]
}
```